Getting a user into a full-page Zoom meeting on the web depends on ordering. Joining happens only in the success callback of initialization, and initialization waits until language files have loaded, which is why `ZoomMtg.init()` is placed within `ZoomMtg.i18n.onLoad()`. Before that come `ZoomMtg.checkSystemRequirements()` for browser compatibility, then `ZoomMtg.preLoadWasm()` and `ZoomMtg.prepareWebSDK()` to preload WebAssembly, then `ZoomMtg.i18n.load('en-US')`. With `ZoomMtg.join()` last, these make up the five steps of the Zoom Meeting SDK Client View quick start.

```javascript
ZoomMtg.i18n.load('en-US');
ZoomMtg.i18n.onLoad(() => {
  // ZoomMtg.init() goes here
});
```